**Can I test with my everyday Claude account and browser?**

*Our connector's sign-up-with-Claude code is on staging. My email is already registered there and I'm always logged in. Good enough for a check?*

That setup misses the requirements. To check sign-up from a connector (signing in with Claude, in beta) on your test server, you need two things:

- A browser that isn't logged in to your product.
- A Claude account whose email address has no account on the test server and appears on the test app's **Test users** list.

Your address is already registered on staging, so use a different Claude account, and make sure its email address is among the test app's **Test users**.